**Q: Hostinger is a web host, so I assume it wouldn't be filed alongside a video tool like InVideo in the "Powered by Claude" directory. Correct?**

No, the two share a category. Anthropic's "Powered by Claude" directory, a curated list of businesses that use Claude, places both Hostinger and InVideo under Creative content. Hostinger's listing describes a web hosting provider whose services include the AI-powered Hostinger Horizons, designed to make creating an online presence fast, affordable and accessible for individuals and businesses. InVideo is listed as an AI-powered video creation platform that helps users make professional videos quickly with AI-driven editing, templates and automated workflows.